**From a need to the kind of content a skill carries**

A multi-step procedure for a specific domain counts as a specialized workflow. Instructions for handling a particular file format or API are a tool integration. A company's own knowledge, schemas and business logic fall under domain expertise, while scripts, references and assets that help with complex and repetitive tasks are bundled resources. These four categories are how the skill-creator guide, kept in the plugin-dev plugin for Claude Code, describes what a skill (a package that extends Claude's capabilities) provides.